**Once I've written my list of AI tasks for the Claude Academy capabilities course, what do I actually say to Claude? And what if its answer seems off?**

In the "Mapping Your Current AI Use" exercise of AI Capabilities and Limitations, you share the list with Claude, or with any AI assistant, and ask:

"For each of these tasks, what's one way this could go wrong if I'm not paying attention?"

Then check whether the failure modes it names, meaning the ways each task could go wrong, feel relatable to you. You don't have to accept them. When they don't fit, push back with the course's suggested reply: "That doesn't match my experience. Here's what actually went wrong..." and fill in what really happened.